**Q: I'm testing Auto mode through our LLM gateway in Claude Desktop. Claude's actions show `Blocked`, and the diagnostics log only says `requested`. What broke?**

A `requested` line for the `cli_api_auto_mode_server_check` event in `cli-diagnostics-log.txt` means that the session asked the model provider to review Claude's actions. If no result line follows and actions show as `Blocked`, either the session couldn't read the provider's verdicts (its decisions on each action), or the response ended before they arrived.

Search the same log for `cli_stream_failed`. If those lines are there, investigate streaming and timeouts. If not, handle it like the `server_unrecognized_result` reason: turn off **Server-side Auto mode checks** for now if Claude Code's built-in safety check hasn't ended (it ends February 16, 2027), then compare what the gateway returned to the client with the requirements for Auto mode checks.